**If I pick "Continue as new project" on my Claude Code session, does the old session shut down?**

No. The original stays in your session list, and if it was in the middle of a turn, it keeps running. Stop it yourself if you don't want the session and the new project working at the same time.

**Continue as new project** sits in the **Continue in project** submenu of a session you started yourself. It creates a project, which is one ongoing conversation where Claude coordinates work across threads (Projects are in public beta). The project opens, Claude reads the session, and it posts **Setup recommendations** in the project conversation for you to confirm. Team and Enterprise plans don't show the **Continue in project** option.